**Q: Support ticket: a customer registered with us through Claude months ago, and now Claude login won't work for her. She's in a Claude Enterprise organization. How is that possible?**

It's a known limitation of signing in with Claude, which is in beta. Some people in Claude Enterprise organizations can't sign in with Claude, and having signed up that way earlier doesn't exempt them. Your customer may be in that group.

The fix belongs in your account design. Give every account another way to log in, including accounts that were first created through Claude, so that Claude is never the sole login method.